**Q: Claude MSIX install dies with 0x80073D28. Can't it just install without the Cowork bits?**

No. Claude Desktop for Windows includes a background service that runs Cowork's virtual machine, and Windows registers that service only when Claude is installed with administrator privileges. The MSIX package never installs without it: registration is complete or the install fails.

Windows therefore refuses a per-user deployment with 0x80073D28, for example an Intune line-of-business app assigned to users, or `Add-AppxPackage` run without administrator rights. Fix it by running Claude Setup (ClaudeSetup.exe) with administrator approval on that device, or by provisioning Claude machine-wide in system context:

```powershell
Add-AppxProvisionedPackage -Online -PackagePath "Claude.msix" -SkipLicense -Regions "all"
```